A platform that uses Enterprise Frontier Safeguards (EFS) with customer-held buckets sometimes needs to see which buckets a given customer has registered. The Claude Admin API answers that question, but it doesn't use the word "bucket" for the resource. Its term is External Storage, so the authenticated request to send is `GET /v1/organizations/external_storage`.